**Q: Checking my understanding of the ticket-triage skill in Anthropic's customer-support plugin: if a core workflow is broken with no workaround but the product still partly works, that's P2 with a 4-hour response, correct?**

Correct. P2, labeled High, is the skill's level for a major feature broken, a significant workflow blocked, many users affected and no workaround. Its indicators are a broken core workflow while the product remains partially usable, multiple users or a key account impacted, time-sensitive work being blocked, and no reasonable workaround.

The SLA (service-level agreement) expectation the skill attaches to P2 has three parts: a response within 4 hours, active investigation the same day, and updates every 4 hours.